**`server.elicitInput()` in the canonical TypeScript pattern**

`server.elicitInput()` is the call at the center of the canonical TypeScript pattern for MCP elicitation (asking the user for structured input mid-tool-call) in Anthropic's `build-mcp-server` skill. It runs only after `server.getClientCapabilities()` shows `caps?.elicitation`, and it takes `mode: "form"`, a `message` and an object `requestedSchema`. The action proceeds only when `r.action === "accept"` and the expected field in `r.content`, here `confirm`, is true.

```typescript
const caps = server.getClientCapabilities();
if (caps?.elicitation) {
  const r = await server.elicitInput({
    mode: "form",
    message: "Delete all items? This cannot be undone.",
    requestedSchema: {
      type: "object",
      properties: { confirm: { type: "boolean", title: "Confirm deletion" } },
      required: ["confirm"],
    },
  });
  if (r.action === "accept" && r.content?.confirm) {
    await deleteAll();
    return { content: [{ type: "text", text: "Deleted." }] };
  }
  return { content: [{ type: "text", text: "Cancelled." }] };
}
```